**Q: I called the Claude API usage analytics endpoint grouped by model and workspace and only got 20 rows back. Is it capped?**

No, 20 is the default page size. The beta Get Token Usage By Dimension endpoint (`GET /v1/organizations/analytics/usage`) has a `limit` query parameter that sets the rows per page, from 1 to 1000. Every combination of your dimensions is still returned across pages.

```
GET /v1/organizations/analytics/usage?starting_at=2026-03-01T00:00:00Z&group_by[]=model&group_by[]=workspace_id&limit=1000
```

You may have heard that `data` can hold more rows than `limit`. That comes from `cost_type`/`token_type` fan-out rows, which do not count toward the limit and occur only on the cost endpoint. The call needs an API key with the `read:analytics` scope or an Admin API key, and organizations with HIPAA readiness enabled get a 400 error.